Everything at a concert ticketing startup runs on AWS, so the team tried Claude on Amazon Bedrock. It soon found no way to submit a season's event blurbs as one bulk job or to have Claude check artist pages online, and it began sketching its own queue and scraper.

Claude Platform on AWS is a separate option from Bedrock. Anthropic operates it, with same-day parity with the first-party Claude API. At GA it offers Message Batches, web search and web fetch, which replace both workarounds, along with the Files API, the Models API, `inference_geo`, code execution, Agent Skills and programmatic tool calling. Bedrock supports none of these.

Message threads, the advisor tool, the MCP connector, self-hosted sandboxes and OpenTelemetry API spans are on Claude Platform on AWS too. They are in beta there, as they are on the Claude API.